The hiring-screener skill in Anthropic's small-business plugin instructs Claude not to present a ranking of candidates as the hiring decision. The skill points out that the owner holds context no resume carries: a reference they trust, how the person fits the crew, or what happened in the interview room. Treating the ranking as the final call takes that judgment away from the owner and puts the responsibility somewhere it does not belong.